**Do I need an open stream per session to notice budget pauses?**

*I've got a large fleet of Claude Managed Agents sessions, each with a spend cap. My plan is to hold an event stream open for every one and watch for the pause. That feels heavy. Is there another way?*

Yes, subscribe to the `session.budget_reached` webhook. A session budget (beta header `managed-agents-2026-04-01`) pauses a session when its list cost reaches the cap. When you're streaming a session, you see that as a `session.status_idle` event with the stop reason `budget_reached`.

For fleets you aren't otherwise streaming, the webhook replaces holding a connection open just to catch that pause. It fires once when a session hits its cap, and its payload names the session, so a single supervisor process can tell which run stopped and decide how to respond.